**How an MCP Authorization Server learns what an employee may access**

Two questions face an MCP (Model Context Protocol) Authorization Server when a company's identity provider (IdP) controls access: which employee is this, and what can that person reach? The answers come from claims, with scope and resource information, in the Identity Assertion JWT Authorization Grant (ID-JAG) that the IdP issued. The server builds its authorization logic on them. In Enterprise-Managed Authorization, this step is known as mapping IdP claims to permissions.